Claude for Intune, the managed Claude app for iPhone and iPad, has a first step that goes through Anthropic. To get started, an organization asks its account team or Claude support to enable Microsoft sign-in for the organization's email domains. Either contact can receive the request. The organization's IT team then finishes setup before employees download the app and sign in.